**Sanity checks in the initiating-coverage skill's valuation reference**

The valuation-methodologies reference of the initiating-coverage skill, part of the equity-research plugin in Anthropic's anthropics/financial-services repository, lists five sanity checks for a valuation. Historical multiples test whether the current valuation is in line with history. Peer comparison asks whether a premium or discount to peers is justified. Implied growth asks what growth the market is pricing in. Implied returns measure the IRR (internal rate of return) from the current price to the target price. Market cap analysis asks whether the total market cap makes sense.